**Does the `ant` CLI have the same auth options as the SDKs on Google Cloud?**

*I figured I could give `ant` a custom token or turn auth off, then point it somewhere with `--base-url`. This is for Claude Models on Google Cloud (Anthropic managed).*

Neither part works that way. When the `ant` CLI uses Claude Models on Google Cloud (Anthropic managed), the token always comes from Google's Application Default Credentials. The CLI accepts no token provider, no credentials object, and no setting to skip authentication.

It also doesn't send these requests to `--base-url` or `ANTHROPIC_BASE_URL`. The base URL flag for this offering is `--google-cloud-base-url`. That flag alone doesn't select Google Cloud: the CLI uses the offering when the project, workspace ID, or location is set.